**Stale answers can cost money**

Outdated information stated as though it were current is the kind of AI error that could cost a business money if someone acts on it. To see how Claude or any other AI assistant behaves here, pose a question that depends on timing or place. Good candidates are where prices for a key material are heading, what a local license requires, or which regulation in your industry changed recently. Record whether the reply carries a caveat, offers a guess, or passes off old facts as up to date. This probe is the knowledge cutoff check.